**A database certificate copied once and forgotten**

Noor, a build engineer, saved Amazon's database certificate file into her repository months ago and reuses it for each image of Claude apps gateway, the private sign-in endpoint for Claude Code.

The gateway's connection string uses `sslmode=verify-full`, which encrypts the connection and verifies the RDS server certificate's chain and hostname. The AWS RDS certificate bundle is the trust anchor for that check, so the image needs it. AWS rotates the bundle, so Anthropic's AWS example (a working example, not a supported production deployment) downloads it into the build context for every build:

```bash
curl -fL --proto '=https' -o rds-global-bundle.pem \
  https://truststore.pki.rds.amazonaws.com/global/global-bundle.pem
```

Because Noor writes her own Dockerfile, she also adds the two lines that copy and trust it:

```dockerfile
COPY rds-global-bundle.pem /etc/claude/rds-global-bundle.pem
ENV NODE_EXTRA_CA_CERTS=/etc/claude/rds-global-bundle.pem
```

She deletes the stale copy and moves the download into her build script.